**Decision Guide: Is Optilogic Suited to Your Supply Chain Question?**

Optilogic is a supply chain design plugin for Claude, listed in the Claude Marketplace. Two checks help decide whether it matches a need: the role of the person asking and the kind of question being asked.

**Check the role.** The listing's "Best for" line covers these groups:

- S&OP/IBP leaders (sales and operations planning; integrated business planning)
- Network design teams
- Transportation teams
- Supply chain modelers and analysts
- Operational planners
- Executives who want a straight answer to a "what if" question without needing modeling expertise

**Check the question.**

*If the question is what would happen under a different network design or sourcing model,* the listing says Optilogic runs what-if scenario analysis on both kinds of model.

*If the question concerns tariffs,* Optilogic says it can model the impact of tariff scenarios.

*If the question is which network strategy to adopt,* the platform is described as able to design strategies and compare them across four kinds of scenario: sourcing, manufacturing, distribution and nearshoring, which means moving supply or production closer to home.

*If the question is about buffer inventory,* the listing says Optilogic can place safety stock throughout the full network. It also reports what reaching a given service level would cost.

A person whose role appears in the first list and whose question matches one of these cases falls within the use that Optilogic describes for its plugin.